# Decision guide: leave Allow Auto mode on, or turn it off?

This guide is for administrators of Claude Desktop on 3P with Google Cloud's Agent Platform (formerly Vertex AI).

**What is changing.** In Auto mode, a safety check reviews Claude's actions and blocks those it judges risky. Sessions request that review from the model provider, and each such request describes the session with details such as folder paths and a user name. When the provider doesn't review, a check built into Claude Code, the engine that runs Claude Desktop's sessions, does the job. The built-in check ends on February 16, 2027, at 10 AM Pacific Time (18:00 UTC), for every organization. Announcements call it "client-side checks" and call the provider's review "server-side checks".

| Your situation | Choice |
| - | - |
| The provider reviews actions for the models your users select | Leave Auto mode on. Sessions that get the review work as before. |
| The provider doesn't review actions for a model users need by the end date | Turn off **Allow Auto mode** (`autoModeEnabled`). |
| You rely on `CLAUDE_CODE_AUTO_MODE_SERVER` set to `0` to stop Code sessions from sending session details to the provider | Turn off **Allow Auto mode** before the check ends. |

The second row follows from what happens to unreviewed actions: after the end date, an action that needs a review and lacks one either waits for a user's approval or doesn't run. The third row exists because sessions ask the provider for the review after that date even when the variable is `0`.

Turning the setting off removes Auto mode from the Claude tab and the Code tab, and the change reaches each user once they quit and reopen Claude Desktop.